**Q: What kinds of agents does Anthropic suggest building with the Claude Agent SDK?**

Anthropic's September 29, 2025 article "Building agents with the Claude Agent SDK" gives four examples:

- **Finance agents** help evaluate investments by accessing external APIs, storing data and running code to make calculations.
- **Personal assistant agents** help book travel, manage a calendar, schedule appointments and put together briefs.
- **Customer support agents** handle high-ambiguity requests, such as customer service tickets, and escalate to humans when needed.
- **Deep research agents** search file systems, synthesize information from multiple sources, cross-reference data across files and generate detailed reports.

Anthropic presents these four as examples and says developers can build much more.